# Questions and Answers: The SDK Child Window in Zoom Custom UI Mode

**Where is this architecture documented for Claude?**
The GitHub repository anthropics/knowledge-work-plugins contains the partner-built Zoom plugin for Claude. It includes a Zoom Meeting SDK (Windows) concepts page called "Custom UI Architecture — How It Actually Works". Readers are expected to know the SDK Architecture Pattern page first, since it is listed as the prerequisite.

**What child window is meant?**
Custom UI mode lets a Windows app host a Zoom meeting in its own window. The SDK renders video into a child HWND (window handle) that it creates inside the app's parent window.

**Does the rendering technology support that design?**
The plugin's page cites it as further confirmation. The SDK's backends are ranked D3D11 FLIP > D3D11 > D3D9 > GDI. The highest-ranked one, D3D11 FLIP, uses `DXGI_SWAP_EFFECT_FLIP_SEQUENTIAL`, and that swap effect requires a dedicated child HWND.

**What does the child window mean for input?**
It has its own WndProc, the procedure that receives window messages, and that procedure intercepts events over the video. The parent's WndProc doesn't see them, so clicks on video have to be handled in `onWindowMsgNotification`.

**Which messages does the SDK pass back?**
Eight messages are forwarded through callbacks. Three concern pointer movement: `WM_MOUSEMOVE`, `WM_MOUSEENTER` and `WM_MOUSELEAVE`. Four concern mouse buttons: `WM_LBUTTONDOWN`, `WM_LBUTTONUP`, `WM_RBUTTONUP` and `WM_LBUTTONDBLCLK`. One concerns the keyboard: `WM_KEYDOWN`.